Every Monday, a security analyst at a regional bank opens a queue of new reports. Many repeat issues she has already logged, and each one needs her to judge how exposed the bank is and write a ticket for developers.

This sorting work is triage, and Anthropic's article "Preparing your security program for AI-accelerated offense" calls it a bottleneck because it requires expert review and classification. The article names three parts that a frontier model can take on. It can deduplicate findings against an existing backlog. It can use its knowledge of the organization's assets to estimate exposure. It can also draft remediation tickets in which the affected code paths are already identified. Anthropic presents this in the context of planning for an order-of-magnitude increase in finding volume, where it suggests considering some automation with humans in the loop.